An engineer inheriting an unfamiliar service can learn which Google Cloud offering of Claude it uses by looking at the URLs of its outgoing requests. If the word `aiplatform` appears in the host, as it does in `aiplatform.googleapis.com`, the service is calling Claude on Google-operated Vertex AI. When the requests go to `claude.googleapis.com`, the service is on the Anthropic-operated offering, Claude Models on Google Cloud (Anthropic managed).